# Case study: reconstructing how a workflow run ended

An operator of a translation service on Claude Managed Agents (beta) asks what became of last night's workflow run, the server-side execution of a program that the agent wrote. The client's log shows an interrupt, then a successful session archive, and no ending for the run.

**Was the interrupt the end?** No. A `user.interrupt` sent to the primary thread, by its ID or with `session_thread_id` omitted, halts the agent's turn and leaves every run open. The run either carried on or paused, and its events might not say which. Any run that ends after an interrupt still sends `workflow_run.status_ended`.

**Why did the log miss the ending?** The archive succeeded with the run open and ended it with `{"type": "stopped"}`. After an archive, `workflow_run.status_ended` and the `workflow_run.phase_ended` of an unfinished phase don't arrive on the stream. Opening a fresh connection wouldn't help, since a stream delivers only events emitted after it opened.

**Where is the answer?** No endpoint lists runs, so the operator lists the session's events, with one `types` entry for each of these:

- `workflow_run.created`
- `workflow_run.status_running`
- `workflow_run.status_idle`
- `workflow_run.status_ended`
- `workflow_run.phase_started`
- `workflow_run.phase_ended`

The first four give state, and the last two give progress. Each response's `next_page` goes back as `page` (`--page` in the CLI, `Page` in C# and Go) until it is `null` or missing.

**Reading the result.** The list shows the run as running after the interrupt, which doesn't rule out a pause. A run with no status event would never have started running.

**If the session had been deleted**, no `workflow_run` event would report the run's end.